Ingrid maintains the web app of a furniture retailer, where buttons, cards and forms all follow an established in-house style. A new checkout screen has arrived as a set of Figma frames. She wants it turned into code that draws on what her project already has, so that the screen fits with the rest of the app.

The Figma plugin for Claude Code has a slash command for this job:

```
/implement-design
```

The command translates Figma frames into code using the project's design system, meaning the shared components and styles that the project is built from. That last condition is why it suits Ingrid: the translation uses her own design system. The plugin connects Claude Code directly to Figma design files, which is how it reaches the checkout frames.